Amara, who maintains software for a public library system, told a bulk cataloging job to stop. When she looks again, the job has not fully halted, and she wonders whether her request failed.

Her job is a Message Batch in the Claude API, a group of Message creation requests sent together, and she canceled it with this call:

```
POST /v1/messages/batches/{message_batch_id}/cancel
```

Cancellation happens in stages. Once it is initiated, the batch enters a `canceling` state. During that state, the system may complete any in-progress, non-interruptible requests before finalizing the cancellation. A batch in `canceling` has therefore begun to cancel but has not finished doing so, and Amara should allow for the possibility that some requests already underway will still complete.